**Singleton Hierarchy document (zoom-meeting-sdk-windows)**

Singleton Hierarchy, at `concepts/singleton-hierarchy.md`, is a navigation guide to the services of the Zoom Windows Meeting SDK. It describes them as a singleton hierarchy, a service tree 4 levels deep. The document belongs to the zoom-meeting-sdk-windows skill in the partner-built Zoom plugin of Anthropic's knowledge-work-plugins repository, which lists it second on the reading path for understanding the SDK's architecture.